Claude in Chrome is a browser extension that lets Claude read, click, and navigate websites alongside the person using it. A task can be launched from three places: the side panel in the Chrome browser, Claude Cowork, or Claude Code. It is offered on paid plans (Pro, Max, Ultra, Team, and Enterprise). Because the extension lets Claude interact directly with websites on the user's behalf, it is still risky, even though it is enhanced with Anthropic's safety classifiers. The Claude Help Center article "Use Claude in Chrome safely" should be reviewed before use.